# Briefing: when parts of a Claude Messages API request don't fit together

Four HTTP 400 error codes in the Claude Messages API report a clash between one part of a request and something else: another tool, a position in the conversation, a stored value or a setting. Two concern tools. Two concern Threads, which are conversations whose state is stored from turn to turn.

**Two tools, one name.** A tool can be made available inside `messages`. If the name it takes already belongs to an available tool of another kind, or to an available tool of another MCP server, the API returns `tool_name_conflict`.

**A reference with nothing behind it.** Position matters for `tool_reference_unresolved`. The error is raised when a tool change or an MCP tool listing points to a tool or MCP server that is not defined at that position in the conversation.

**A fixed field that moved.** Certain fields have to hold the same value on every turn of a Thread. A request that departs from the stored value gets `thread_fingerprint_mismatch`, with a message naming each field concerned. Sending the stored values resolves it. To change the values, the caller replays the full conversation with `thread: {"type": "create"}`.

**An option that Threads lack.** `thread_unsupported_request` appears when `thread` is combined with something Threads do not support, which may be a request field or an organization setting. The offending item is named in `unsupported`, when that is present. The ways out are to change that field or to send the full conversation without `thread`.